**Porting Claude Agent SDK options between languages**

When you move an agent's configuration from the Python Claude Agent SDK to the TypeScript one, the option names change case. Underscored snake_case names become camelCase. The list of pre-approved tools goes from `allowed_tools` to `allowedTools`, the permission mode from `permission_mode` to `permissionMode`, and the custom system prompt from `system_prompt` to `systemPrompt`. Values such as `"Read"`, `"Glob"` and `"acceptEdits"` are written identically in both languages.

```typescript
options: {
  allowedTools: ["Read", "Glob"],
  permissionMode: "acceptEdits",
  systemPrompt: "You are a senior Python developer. Always follow PEP 8 style guidelines."
}
```